On a genealogy site, a chat helper cleans up a list of ancestors in one call and answers questions about it in the next. The developer has been pasting the whole cleaned list into every follow-up prompt. The Claude API's code execution tool avoids this through container reuse: each response names the sandbox container it ran in, and sending that ID back keeps its files available.

```python
client = anthropic.Anthropic()
tools = [{"type": "code_execution_20250825", "name": "code_execution"}]

response1 = client.messages.create(
    model="claude-opus-5-6",
    max_tokens=4096,
    messages=[{"role": "user", "content": "Save the birth years 1851, 1878, 1903 to '/tmp/years.txt'"}],
    tools=tools,
)

response2 = client.messages.create(
    container=response1.container.id,
    model="claude-opus-5-6",
    max_tokens=4096,
    messages=[{"role": "user", "content": "Read '/tmp/years.txt' and compute the gaps between years"}],
    tools=tools,
)
```

In this Python SDK example, both calls list the tool, and the second carries only the new user message, yet `/tmp/years.txt` is readable. A container expires 30 days after creation. Referencing an expired one returns an error, and resending without `container` starts a new one.